Working well with AI calls for four skills: choosing which work to hand over, stating needs clearly, checking output before acting on it, and taking full ownership of the outcome. Claude Academy's AI Fluency for Builders course names these skills Delegation, Description, Discernment, and Diligence, in that order. All four names begin with the letter D, and together they make up the 4D Framework for AI Fluency.